**I assumed a shadow run was basically free and that measuring ends at cutover. Is that right for a Claude API cost project?**

Neither holds. Keep-or-revert is settled first, on eval evidence. The winning configuration should then be shadow-run on live traffic before cutover, and that roughly doubles production spend while it runs, so it needs its own approval apart from the eval budget.

After cutover, leave the eval running and confirm the savings in the usage and cost reports. One condition limits that confirmation: the traffic must be attributable to your workload. A shared API key can prevent this, and in that case the reports can't confirm the saving.